A freelance developer named Tobias inherits a remote music-lesson site written by someone else. The code that draws the teacher's camera feed in the browser calls `renderVideo()`, and it isn't working. He wants to know whether to debug that call or replace it.

He should replace it, according to the video-sdk/web skill in the partner-built Zoom plugin for Claude, found in the anthropics/knowledge-work-plugins repository. The skill covers the Zoom Video SDK for Web, Zoom's JavaScript library for custom browser video sessions. Under "renderVideo() doesn't work", its answer is to use `attachVideo()` instead, and it notes that `renderVideo()` is deprecated.

The change takes one extra step: `attachVideo()` returns a VideoPlayer element, and Tobias needs to append that element to the DOM. The skill points to its Video Rendering example, examples/video-rendering.md, for displaying video with `attachVideo()`.